Developers hunting for a cache switch for the model that advises their agent mid-turn will not find one in Claude Managed Agents (beta), and they do not need it. Enabling the advisor with a `type` and a `model` is the whole setup; a `caching` field does not exist on this surface. Prompt caching for the advisor is applied automatically by the platform.